**400 error when I pass an image link to the Claude API**

*My image is public and opens fine in a browser, and its address starts with `http://`. The Claude API returns a 400. What's wrong?*

The URL must start with `https://`, or the Claude API returns a 400 error, so your `http://` address explains the failure. To send an image by link, put the public URL in the image block's `source` with `type` set to `"url"`, and the API fetches the image from that address. In Python the block looks like this:

```python
{
    "type": "image",
    "source": {
        "type": "url",
        "url": "https://platform.claude.com/docs/images/vision-example.jpg",
    },
}
```

If the image has no public `https://` address, send it as base64 text in the request, or upload it with the Files API and send its file ID.